**Decision guide: loading CITE-seq data for totalVI**

totalVI is a model for CITE-seq data, which pairs RNA with surface proteins measured as antibody-derived tags (ADT). The scvi-tools skill in Anthropic's Bio-Research plugin shows how to load such data, and the route depends on where the data comes from. The workflow begins with five imports:

```python
import scvi
import scanpy as sc
import mudata as md
import numpy as np
import pandas as pd
```

**If the data is 10x Genomics Cell Ranger output**, read the HDF5 file with `gex_only=False` and separate the features by type:

```python
adata_rna = sc.read_10x_h5("filtered_feature_bc_matrix.h5", gex_only=False)
adata_protein = adata_rna[:, adata_rna.var['feature_types'] == 'Antibody Capture'].copy()
adata_rna = adata_rna[:, adata_rna.var['feature_types'] == 'Gene Expression'].copy()
```

**If the data is an `.h5mu` file in MuData format**, read it and copy out each modality:

```python
mdata = md.read_h5mu("cite_seq.h5mu")
adata_rna = mdata['rna'].copy()
adata_protein = mdata['protein'].copy()
```

**If the data is imported from Seurat**, take the original assay. Seurat's `NormalizeData(normalization.method = "CLR")` transforms the counts, and totalVI needs raw ADT counts, not CLR-normalized values.

Once `adata_rna` and `adata_protein` exist, they are merged into one AnnData object, because totalVI expects the protein data in `obsm`. The protein matrix is converted with `.toarray()` when it has that method, and the protein names go into `uns`:

```python
adata = adata_rna.copy()
adata.obsm["protein_expression"] = adata_protein.X.toarray() if hasattr(adata_protein.X, 'toarray') else adata_protein.X
adata.uns["protein_names"] = list(adata_protein.var_names)
```

The raw RNA counts are kept as well. After quality control, the skill saves them with `adata.layers["counts"] = adata.X.copy()`.